**Q: I've written C++ for years and I add `override` to everything out of habit. I assume that's worth doing for Zoom Meeting SDK event listeners on Windows too?**

That habit matches the advice in the Zoom plugin's Windows Meeting SDK troubleshooting checklist, found in Anthropic's knowledge-work-plugins repository. For classes that implement the SDK's event interfaces, such as `IAuthServiceEvent` and `IMeetingServiceEvent`, it recommends the `override` keyword as a way to catch signature mismatches. It pairs this with a second check: verify that each of your method signatures matches the SDK headers exactly. Both items appear in its list of checks for the compiler error `C2259`, "cannot instantiate abstract class."